Two hazards come with declaring gems inside a Ruby script for an Agent Skill. First, no lockfile exists, so the version has to be written explicitly into each gem line, as in the example below. Second, interference can come from a `Gemfile` or a `BUNDLE_GEMFILE` env var that is already present in the working directory. Both points concern `bundler/inline`, the Bundler feature that lets the script list its own gems in a `gemfile do ... end` block.

```ruby
gem 'nokogiri', '~> 1.16'
```